Coming from ordinary chat requests, a developer at a bike-share operator drafts each new rebalancing run with the model name, instructions and tool list next to the agent's ID. A colleague asks why those three things are repeated on every call.

They do not belong at that level. In Claude Managed Agents (beta), `model`, `system`, `tools`, `mcp_servers` and `skills` are top-level fields of the agent, set when it is created. A CreateSession request that names the agent by string ID (shorthand for the latest version) or as `{type: "agent", id, version}` takes all five from the agent:

```json
{
  "agent": { "type": "agent", "id": "agent_def456", "version": 4 },
  "environment_id": "env_abc123",
  "title": "Morning dock rebalancing"
}
```

One exception exists. Passing `agent` as `{type: "agent_with_overrides", id, version?, ...}` lets those fields appear inside the `agent` object as overrides local to that session.